**Briefing for agents who pick up a triaged ticket**

Tickets processed with ticket-triage arrive with a structured assessment. The skill belongs to the customer-support plugin in Anthropic's GitHub repository anthropics/knowledge-work-plugins, and its job is to categorize, prioritize and route an incoming ticket or customer issue and to suggest an initial response.

The header of the assessment follows this template:

```
## Triage: [One-line issue summary]

**Category:** [Primary] / [Secondary if applicable]
**Priority:** [P1-P4] — [Brief justification]
**Product area:** [Area/team]
```

Five sections come after the header.

- **Issue Summary** describes in 2–3 sentences what the customer is experiencing.
- **Key Details** records the customer, the impact, whether a workaround is available, not available or unknown, any related tickets that were found, and whether the problem is a known issue.
- **Routing Recommendation** names a team or queue and gives brief reasoning.
- **Suggested Initial Response** is a draft first message to the customer. It acknowledges the issue, sets expectations and provides a workaround if one is available.
- **Internal Notes** is written for the agent. It holds additional context, reproduction hints when the ticket is a bug, and escalation triggers to watch for.

Once the assessment has been presented, the skill tells Claude to offer four ways to continue. Its wording is:

- "Want me to draft a full response to the customer?"
- "Should I search for more context on this issue?"
- "Want me to check if this is a known bug in the tracker?"
- "Should I escalate this? I can package it with /customer-escalation."